`runner.append_messages()` in the Claude Python SDK's tool runner (beta) takes over message history when called inside the loop. The runner then skips its automatic append for that iteration, so include the assistant message and the tool result in what you pass, followed by any extra message. `generate_tool_call_response()` computes the tool result.

```python
for message in runner:
    if message.stop_reason != "tool_use":
        continue

    tool_response = runner.generate_tool_call_response()
    if tool_response is not None:
        runner.append_messages(
            message,
            tool_response,
            {"role": "user", "content": "Please be concise."},
        )
```